Removing a plugin that is no longer wanted, changing how one is configured, or managing marketplaces can all be done without leaving VS Code when using the Claude Code VS Code extension. These tasks live in the same place as plugin installation, the plugins dialog. To get there, type `/plugins` in the chat panel's prompt box. Plugins are what supply Claude Code with added skills, hooks, and MCP (Model Context Protocol) servers.